A wedding photographer who has always forecast from a spreadsheet export wonders whether her results are now second-rate, or whether connecting more tools would change how risks are judged. The cash-flow-snapshot skill in Anthropic's small-business plugin lists what stays the same when ledgers, Shopify and Ramp are added as sources. The CSV path remains fully supported and still produces the same forecast. Confidence bands, the ranges around projected figures, still come from each customer's historical payment variance. Risk flags still name the specific customer, the amount and the days overdue, so a late-paying client of hers is identified directly. Claude must never invent a number, and a source that returned nothing is reported by name as unavailable.